An inquiry that comes in after a small business has closed, such as a Monday night catering request, can be answered before the owner returns. Claude qualifies the lead, writes a response containing two real openings taken from the owner's calendar, and records it in the CRM, the system that tracks customers and leads. An owner who lets this run unattended may find the lead booked on Tuesday morning, while one who does not finds the reply held for approval. In Anthropic's Claude for Small Business plugin, this standing, owner-scheduled workflow covers website, email, and chat inquiries and is named `/speed-to-lead`.